After a weekend outage, an observability engineer repaired the collector that receives her organization's Claude Platform telemetry. The collector is healthy again, yet the dashboards stay empty.

A telemetry destination, the place registered for the organization to send telemetry to, can be disabled automatically after deliveries to it fail. The Claude Compliance API's activity feed records this as `platform_telemetry_destination_auto_disabled`. No telemetry is sent to the destination until an administrator enables it again, so repairing the collector is not enough. Registration of a destination appears as `platform_telemetry_destination_created` and deletion as `platform_telemetry_destination_deleted`. She checks for both possible causes with the `activity_types[]` filter:

```http
GET /v1/compliance/activities?activity_types[]=platform_telemetry_destination_auto_disabled&activity_types[]=platform_telemetry_destination_deleted
```

If the auto-disabled activity shows up, her next step is to ask an administrator to enable the destination again.